**How to answer a mix of quick and slow tool calls with the Claude Messages API (Python)**

Parallel tool use on Claude Platform is the case where one Claude response carries calls to several tools. Those tools don't have to be alike: some can be async, meaning the application runs them in the background and sends their final results later. Async tools work on the models that support them, in a loop that calls the Messages API directly, because the SDK's tool runner doesn't support them.

1. **Expect more than one call.** Go through every `tool_use` block in the response, since each block is a separate call.
2. **Sort the calls by speed.** A package listing finishes right away. A test suite that takes minutes belongs in the background.
3. **Answer the quick calls.** Take the call from its `tool_use` block, do the work, and format the answer as a `tool_result` block.
4. **Start the slow calls.** Answer each with a running result, track it, and send the final output afterward as a late result.
5. **Turn errors into results.** If a quick tool fails or a slow tool can't start, answer that call with a `failed` result:

```python
def failed_result(tool_use_id: str, error_text: str) -> dict:
    return {
        "type": "tool_result",
        "tool_use_id": tool_use_id,
        "content": error_text,
        "status": "failed",
    }
```

An error that escapes and ends the loop costs the program Claude's response and any late results that it was about to send. The calls behind those results stay `running`, and sending the conversation again can then return the `unexpected tool_use_id` error.